**Q: If I ask Anthropic's Small Business plugin to look up a record in my CRM by some bit of text, what does the skill actually call?**

That depends on the CRM, and the field mapping in the plugin's `crm-of-record.md` lists free-text search for three of them. HubSpot uses `search_crm_objects`. Zoho CRM uses `searchRecords`, or `executeCOQLQuery` for anything selective.

Salesforce takes three steps with the Headless 360 tools through which the plugin reaches it. The skill runs `discover` for "search records", runs `describe` on what it found, and then runs `dispatch_readonly`. For anything selective, it uses SOQL, Salesforce's query language, through the query operation with the same three steps.